The dashboard is empty. Samuel, an observability engineer at a food delivery company, has just pointed his Anthropic organization's monitoring data at a new collector. His workaround so far is to refresh the page and wait, but he would rather have his Rust setup script try the configuration on demand.

The Anthropic Rust SDK has a method for testing an organization telemetry destination: `client.organization().telemetry_destinations().test(TelemetryDestinationTestParams)`. It sends `POST /v1/organizations/telemetry_destinations/{destination_id}/test`, where `{destination_id}` stands for the destination under test.

```rust
// params: TelemetryDestinationTestParams
// awaiting yields TelemetryDestinationTestResponse
client.organization().telemetry_destinations().test(params).await
```

The awaited call returns `TelemetryDestinationTestResponse`, a type of its own rather than the `TelemetryDestination` that `create`, `retrieve` and `update` return. Samuel adds the test as the last step of his setup script.